A head of engineering services kept getting staffing decisions wrong because nobody could say who had spare time, and the team's tracking tool was always behind. He found a relevant account from Cooke, the family-owned seafood company. Patti Stevens, Cooke's director of strategy, said in Anthropic's August 20, 2026 article: "Together, monday and Claude help us read team capacity and make smarter allocation calls." She described how the tool's role had changed: "Monday used to be a platform we had to update. Now we operate from it." Cooke runs resource management on Claude and monday.com together, alongside project delivery and contract management. The engineering head took Stevens's words as her own report on Cooke's experience and brought them to his next planning meeting.